Counsel for a small manufacturer doubts that any standard list of evidence will suit her case. Some usual records do not exist at her company, and she knows of one unusual record that matters.

The employment-legal plugin in Anthropic's claude-for-legal repository builds in a chance to adjust. In Step 3 of opening a matter, its internal-investigation skill tells Claude to generate a sources checklist, meaning a list of interviews and records to gather, based on the investigation type. Claude presents it to the attorney and asks:

"Does this fit your matter? Let me know if any items are not applicable (I'll mark them N/A) or if there are additional sources specific to this situation."

She can name the items to mark N/A and add her own. After presenting the checklist, Claude writes it to:

```
~/.claude/plugins/config/claude-for-legal/employment-legal/investigation-[slug]/sources-checklist.yaml
```